`stop_reason: "pause_turn"` is returned when Claude's server-side agentic loop, the loop that runs server tools such as web search, stops before a turn is complete. In the Message Batches API, the loop can run more iterations in a turn before returning this value than it can for a synchronous Messages API request. The reason is that a batch request has no open connection to maintain.